"Approve automatically" is one of two New member approval modes in a Claude Team or Enterprise organization, the other being "Require admin approval." Under it, a user who asks to join is added automatically and placed in the organization's lowest available seat tier. Admins should note the billing effect: billing starts the moment the user joins, and when the organization has no available seats, billing auto-expands and a new seat is purchased immediately.